**Can Claude Cowork do a whole market sizing, or only the number crunching?**

*I have no research on this market yet. Do I need to collect reports first and then hand them to Claude for the math?*

You don't need to gather anything first. Claude Cowork, a workspace in Claude, can run a market sizing analysis end-to-end: it does the research, performs the analysis and produces formatted deliverables. There are two ways to begin. If you already hold research or company data, give it to Claude as the starting point. If you have nothing, let Claude work from scratch on the market question you describe. Both routes cover the same three stages, from research through to finished files.